**Code review flagged `fs.writeFileSync(f.filename, buffer)` in my script that downloads Managed Agents outputs. Saving under the original name seems natural. What's wrong?**

The reviewer is right. For files listed from a Claude Managed Agents session with the beta `client.beta.files.list` call in the TypeScript SDK, `filename` is an untrusted value and must not be used as a local path. Build the path from the file's `id`, inside a directory you choose, such as `session_files/${session.id}/${f.id}`:

```typescript
const outDir = `session_files/${session.id}`;
fs.mkdirSync(outDir, { recursive: true });

const outPath = `${outDir}/${f.id}`;
fs.writeFileSync(outPath, buffer);
console.log(`Saved ${f.filename} to ${outPath}`);
```

Here `f` is the listed file and `buffer` holds its downloaded bytes. The name still appears in the log line, so you can tell which ID matches which file.